An organization that has not yet migrated to usage-based Claude Enterprise billing, and whose members hold Standard and Premium seats, can expect its credit arrangements to remain the same for now. These are the usage credit options of the seat-based Enterprise plan. They persist up to the point of migration, along with the plan's seat types and usage limits, but the seat-based billing model does not extend beyond the organization's next contract renewal.